**Retention errors on Claude Opus 5.6, by platform**

Claude Opus 5.6 rejects requests that don't satisfy its 30-day data retention requirement, and the status code depends on the platform:

| Platform | Error |
|---|---|
| Claude API | 400 |
| Claude Models on Google Cloud (Google managed) | 403, until data sharing is turned on |

Organizations eligible to use the model with zero data retention (ZDR) aren't subject to the requirement, and Claude Opus 5.5 has no equivalent rule.